Months ago, Adaeze tried out several add-ons for Claude while freelancing on a client's website. Now she wants to drop two that she never uses, adjust a third, and tidy up her marketplaces. She assumes this cleanup happens somewhere different from where she installed them.

It happens in the same place. The add-ons are plugins, which bring skills, hooks, and Model Context Protocol (MCP) servers to Claude Code. In the Claude Code VS Code extension, Adaeze types `/plugins` in the prompt box at the bottom of the chat panel, and the plugins dialog opens. That dialog does more than offer an **Install** button: from it she can uninstall the two unused plugins, configure the third, and manage marketplaces.